**The requested model keeps running after a fallback**

A developer notices that follow-up Claude API requests never go directly to the model that answered after an earlier refusal, even though `fallbacks` is set and the conversation's start hasn't changed. Three setups explain this. The requests may continue a message thread, they may fall under zero data retention (ZDR), or they may use customer-managed encryption keys. With the last two the API records nothing to route by. None of the three gets sticky routing, the direct-to-fallback behavior of server-side fallback (beta).